An executive assistant who supports a chief operating officer receives a quick request: find out which everyday workplace software makers have recently listed partner offerings for the AI system that the company uses.

The names appear in the Claude changelog for November 4, 2026. On that date Anthropic announced new listings in Claude Marketplace, where teams find partner tools and services to get more from Claude. The productivity additions included Asana, Glean, monday, and Zoom. Productivity was one of four categories in the update; the others were security, developer infrastructure, and creative work. The assistant can reply with the four names, the date of the announcement, and the note that Claude Marketplace then offered over 25 partner agents and products in total.